**UpdateVault and UpdateCredential both use `POST`**

UpdateVault changes a vault, and UpdateCredential changes one secret stored in a vault. In the Claude Managed Agents API (beta), each is a `POST` sent to the path of the resource being changed, with no suffix after the ID.

```
POST /v1/vaults/{vault_id}
POST /v1/vaults/{vault_id}/credentials/{credential_id}
```

Creation uses `POST` as well, but it targets the collection path, which has no ID for the new resource.